**Must I prompt each step separately?**

*I figured I'd need three messages for Claude Managed Agents: write the code, run it, check the result. Correct?*

A single message can be enough. Take a coding agent on `claude-opus-5-6` with the prebuilt `agent_toolset_20260401` tools in Claude Managed Agents (beta), asked once to create a Python script that saves the first 20 Fibonacci numbers to `fibonacci.txt`. It creates the script with the `write` tool, executes it in the sandbox with `bash`, and calls `bash` again to verify the file. Printed from the event stream, the run looks similar to this:

```text
[Using tool: write]
[Using tool: bash]
The script ran successfully. Let me verify the output file.
[Using tool: bash]
fibonacci.txt contains the first 20 Fibonacci numbers (0 through 4181).
```